Kenji, a product manager, added some draft launch plans to a project in Claude Desktop on third-party (3P). Later a colleague mentioned having read them, in the `~/Documents/Claude` folder that Kenji shares with his team.

The explanation lies in his administrator's `allowedWorkspaceFolders` setting, the managed list of folders that users may attach:

```json
["~/Documents/Claude"]
```

In Claude Desktop 20.24353.0 or later, if this list leaves out `~/Claude/Projects`, the app keeps the files that users add to a project in `Claude/Projects` inside a listed folder that is in the user's home folder. Listing either `~/Documents` or `~/Documents/Claude` puts the files in `~/Documents/Claude/Projects`. When a user shares that listed folder with other people, those people can read the project's files, which is how the colleague found Kenji's drafts.